Chen is on call for a Go service whose requests to Claude keep getting throttled during busy hours. He wants his diagnostics command to print the caps that apply to the one workspace the service uses.

The Anthropic Go SDK exposes these through the beta method `client.Beta.Organization.Workspaces.RateLimits.List`. He passes a context, the workspace ID and an `anthropic.BetaOrganizationWorkspaceRateLimitListParams` value. The method calls GET /v1/organizations/workspaces/{workspace_id}/rate_limits and returns `*pagination.PageCursor[anthropic.BetaWorkspaceRateLimit]`. That is the `PageCursor` pagination type, not the `Page` type that `Workspaces.List` returns. It is also a different method from `client.Beta.Organization.RateLimits.List`, which calls GET /v1/organizations/rate_limits and takes no positional workspace ID.

```go
// query is an anthropic.BetaOrganizationWorkspaceRateLimitListParams
limits, err := client.Beta.Organization.Workspaces.RateLimits.List(ctx, workspaceID, query)
```